An error-handling wrapper for a music streaming service treats every `400` as "bad input" and knows no other status. Its author manages which hosts Claude may reach, searches the codebase for the phrase "Bundle Domain" from a log line, and finds nothing by that name.

In the Claude Tag API, a beta for Claude Enterprise organizations only, the entries that allow or block hosts are a Bundle's domain entries. The error messages call them "Bundle Domains". Requests that change them can fail with these domain errors:

| Code | Status |
|---|---|
| `domain_already_exists` | `409` |
| `domain_read_only` | `400` |
| `domain_limit_exceeded` | `400` |
| `credential_host_restricted` | `400` |

The wrapper therefore needs a `409` branch for the one exception. Because several causes share `400`, it should also read `error.details.error_code` to tell them apart. When a response carries no code, the status is the guide.